The version string `ip_ranges_version` identifies one stored IP allowlist in the Claude Admin API (beta). Every write to `POST /v1/organizations/ip_allowlist` must include it next to `ip_ranges`, since both fields are required. The value comes from the caller's read of the list. When the submitted version no longer matches the stored list and the request would change that list, the API answers 409 and saves nothing. Recovery means reading the list again, applying the intended change to what comes back, and sending the result.